**`401` and `403` in self-hosted Claude Managed Agents single sign-on**

A `401` from a self-hosted Claude Managed Agents server during single sign-on means the OIDC token failed a check. The matching log line contains `oidc token` and states the reason. A `403` at sign-in has a different cause: none of the token's groups match an entry in `roles`, the group-to-role mapping in the issuer entry. Its log line contains `token holds no role`.